**Q: Dynamic workflows in Claude Code sound like "subagents, but more of them." What actually differs?**

The difference is who decides what runs next. Both features do their work outside your main conversation.

Subagents are workers that Claude spawns. Claude chooses turn by turn what runs next, and each subagent returns a summary to the conversation that spawned it.

A dynamic workflow is a script that Claude writes, and the script makes those decisions. It runs many subagents in the background and returns one result. So a workflow is built on subagents, but the script controls the sequence, and you get a single result back where separate subagents would each send their own summary.